Tomorrow a developer pitches a museum audio-guide concept and wants to show the curators Claude's reply building up live on a projected terminal. No application exists yet, and writing one overnight just for the demo seems wasteful.

The `ant` CLI, a command-line way to call the Claude Messages API, covers this with one flag. `ant messages create` sends a message, and adding `--stream` makes the response arrive incrementally instead of all at once:

```bash
ant messages create --stream \
  --model claude-opus-5-6 \
  --max-tokens 1024 \
  --message '{role: user, content: "Hello"}'
```

Here `--model` selects Claude Opus 5.6 by its ID, `--max-tokens` sets the limit on the response, and `--message` supplies the user's turn with its role and content. For the demo, the developer swaps `"Hello"` for a request to describe one of the exhibits and leaves the other flags as they are.